A brewery equipment supplier prototyped a manual lookup tool on the Claude API, uploading each manual once and referring to it by ID. Production will run on Amazon Bedrock, and the developer wonders whether switching to another model, or to an agent, would let the upload-and-reference approach carry over.

It would not. On Amazon Bedrock, PDF support covers all Claude models but accepts base64 sources only, and that restriction is the same for the Messages API and for Managed Agents. The prototype's `{"type": "file", "file_id": ...}` source has to become encoded data sent in the request. In Python, the developer reads the file, encodes it and builds the `document` block for a Messages API call:

```python
import base64

with open("document.pdf", "rb") as f:
    pdf_data = base64.standard_b64encode(f.read()).decode("utf-8")

document = {
    "type": "document",
    "source": {
        "type": "base64",
        "media_type": "application/pdf",
        "data": pdf_data,
    },
}
```